**Questions about the `type` field in Managed Agents toolset entries**

*What must the toolset entry contain?*
In Claude Managed Agents, the built-in tools are switched on by an entry in the agent's `tools` array, and only one field of that entry is mandatory: `type`, set to `"agent_toolset_20260401"`. The other two fields are optional. `default_config` supplies settings for all the tools, and `configs` lists overrides for particular ones.

*Is the `type` inside a `configs` item the same thing?*
No. An override looks like `{ "name": "...", "type": "...", "enabled": bool, "permission_policy": {...} }`, and its `type` repeats the value of `name`. The `name` picks one of the eight built-in tools: `bash`, `read`, `write`, `edit`, `glob`, `grep`, `web_fetch` or `web_search`. Items for the two web tools can carry web settings as well.

*I sent only `name`. Why did a `type` come back?*
The server works it out from `name`, so a request may skip it, while every response includes it. These two items describe the same override:

```json
{ "name": "grep", "enabled": false }
```

```json
{ "name": "grep", "type": "grep", "enabled": false }
```

*What role does that field play in the SDKs?*
It is the discriminator. Anthropic's typed SDKs model a `configs` item as a union with eight members, one per built-in tool, among them `BetaManagedAgentsBashToolConfigParams`, `BetaManagedAgentsWebSearchToolConfigParams` and `BetaManagedAgentsWebFetchToolConfigParams`. The value of `type` tells the members apart.